`cwd` and `repo` are two ways to set the working directory in a Claude Code deep link (`claude-cli://open`): `cwd` takes an absolute path and `repo` takes a GitHub `owner/name` slug. When a link passes both, `cwd` takes precedence and `repo` is ignored. That precedence holds even if the `cwd` path does not exist.